**Why the MCP Inspector rejects a non-loopback OAuth redirect URI**

During OAuth in the MCP Inspector CLI or TUI, the authorization code arrives at a local listener over plaintext `http`. For that reason the redirect URI may only use `localhost`, `[::1]`, or an address in the `127.x.x.x` range such as `127.0.0.1`. A different host fails, with no override available. Left unconfigured, the URI is `http://127.0.0.1:6276/oauth/callback`. To pick another loopback URI, pass `--callback-url <url>` or set its fallback variable `MCP_OAUTH_CALLBACK_URL`, which `mcpdo` (the separate experimental connection client) reads as well.